**Updating alerts that match Claude Code runner logs**

Alerts that search for `may be severed` or `NOT reaching the child` stopped having anything to match on December 17, 2026, because both strings were taken out of the logs. The replacements to watch for are `WARNING` lines with `NOT delivered` or `never acked`. This was a breaking change to the Claude Code self-hosted runner in release 2.1.352.